**Is the `:?` in `${PROXY_IMAGE:?}` stray punctuation? I was about to clean it out of the tunnel's Compose file.**

It's intentional. The reference `docker-compose.yaml` for a Claude Enterprise MCP tunnel writes every value that comes from `.env` in the form `${VAR:?}`, and all three services do it. `setup` and `mcp-proxy` get their image from `PROXY_IMAGE`, and `tunnel-client` gets its image from `TUNNEL_CLIENT_IMAGE`. The tunnel's ID and domain arrive the same way, as these lines from the different services show:

```yaml
image: ${PROXY_IMAGE:?}              # setup, mcp-proxy
image: ${TUNNEL_CLIENT_IMAGE:?}      # tunnel-client
- --tunnel-id=${TUNNEL_ID:?}         # setup
- --tunnel-domain=${TUNNEL_DOMAIN:?} # setup
```

`mcp-proxy` has `-tunnel-domain=${TUNNEL_DOMAIN:?}` in its command, and `tunnel-client` has `TUNNEL_ID: ${TUNNEL_ID:?}` under `environment`. The real values belong in `.env`.